**I'm writing a state handler for dreams in Claude Managed Agents. What statuses exist, and which are final?**

There are five. A dream (research preview) is the asynchronous job that reorganizes a memory store using past sessions, and its `status` field takes these values:

| `status` | Meaning |
| --- | --- |
| `pending` | The dream was created and is waiting in the queue. |
| `running` | The pipeline is working, and `usage` changes as it progresses. |
| `completed` | The run succeeded, and `outputs` holds the new memory store. |
| `failed` | The run ended with an error. |
| `canceled` | The run was canceled. |

Treat `completed`, `failed` and `canceled` as terminal. After `failed` or `canceled`, the output memory store is left as it was. C# and Go spell the field `Status`.